**Humach and Claude in four stages: choice, result, plan, vision**

The Claude customer case study on Humach, a customer experience solutions provider, covers finished work and intended work. The stages below keep them apart.

**Stage 1: the choice (completed).** Humach and its partner Innovative Solutions selected Claude in Amazon Bedrock on four grounds. Versatility meant that a single model family served multiple use cases. On accuracy, they found better responsiveness and output quality than other models gave, although the case study names no model versions. Integration was simpler because Bedrock availability eased deployment and fit Humach's existing AWS infrastructure. Cost-effectiveness came from using one model family for multiple tasks instead of integrating disparate solutions.

**Stage 2: the result (reported).** According to the case study, the solution led to a 15-20% increase in operational efficiency. That gain was achieved through optimized responses from Custom Language Models, which build tailored knowledge bases from client-specific content.

**Stage 3: the plan (stated, under exploration).** Humach said it plans to use Claude and other AI technologies more widely in mAI Pilot, its platform. It was exploring deeper sentiment analysis, sophisticated content generation, and AI-powered testing and evaluation of its own systems.

**Stage 4: the vision (long view).** Chief Product Officer Bruce Sharpe envisions AI-powered digital workers that take natural language requests and handle complex tasks, eliminating the need for elaborate, predefined workflows. Sharpe described the idea as "an individual persona that you can send information or requests to, and it does it on your behalf."